A recipe platform's catalog-tagging agent on `claude-opus-5-6` keeps wrapping up early, reporting progress with plenty of allowance unspent. Its loop resends the full conversation history on every request and also lowers `remaining` each time by the tokens just used.

The agent uses a task budget, a Claude Platform beta feature (header `task-budgets-2026-03-13`) that gives Claude an advisory token allowance and a server-side countdown. The optional `remaining` field in `task_budget` carries a remainder from a prior request. Decrementing it while also resending full history gives the model an under-reported budget. The countdown drops faster than it should, and Claude finishes earlier than the budget allows.

The fix is to stop mirroring the countdown client-side. The developer sets a generous `total`, omits `remaining` so that it defaults to `total`, and lets the model self-regulate:

```json
{ "task_budget": { "type": "tokens", "total": 64000 } }
```